**The seven credential operations in the Managed Agents API**

CreateCredential, ListCredentials, GetCredential, UpdateCredential, DeleteCredential, ArchiveCredential and McpOauthValidate are the seven operations on credentials, the individual secrets stored in a Claude Managed Agents vault (beta).

```
POST   /v1/vaults/{vault_id}/credentials                                     CreateCredential
GET    /v1/vaults/{vault_id}/credentials                                     ListCredentials
GET    /v1/vaults/{vault_id}/credentials/{credential_id}                     GetCredential
POST   /v1/vaults/{vault_id}/credentials/{credential_id}                     UpdateCredential
DELETE /v1/vaults/{vault_id}/credentials/{credential_id}                     DeleteCredential
POST   /v1/vaults/{vault_id}/credentials/{credential_id}/archive             ArchiveCredential
POST   /v1/vaults/{vault_id}/credentials/{credential_id}/mcp_oauth_validate  McpOauthValidate
```

Every one of these paths starts with the vault that holds the credential. GetCredential returns metadata, and McpOauthValidate applies to MCP OAuth credentials.